**`the source file is not valid UTF-8 text` (Claude Code artifact publish)**

Claude Code gives this message in the Artifact tool result when the bytes of the file Claude tried to publish don't decode as text. A companion message covers files whose text already holds the replacement character `U+FFFD`. Both refusals come before any upload. Each names the first line and column to fix, and appends a count such as `(+2 more)` when further positions follow.

```text
file_path: the source file is not valid UTF-8 text (first invalid byte at line 12, column 40). It may be saved in another encoding or contain binary data. Rewrite it as UTF-8, then publish again. Nothing was published.
```